**Reading or removing a single allow or block entry in Claude Tag**

When an allow or block entry on a Claude Tag Bundle is deleted, the traffic it governed falls to whatever else covers those requests. Such an entry is called a Bundle Domain, and Anthropic's beta Claude Tag API addresses it by `bundle_id` and `domain_id`. Sending `DELETE` to the path below is the Delete Bundle Domain operation. Sending `GET` to the same path fetches that single entry, and this is Get Bundle Domain.

```
/v1/organizations/claude_tag/bundles/{bundle_id}/domains/{domain_id}
```